**I maintain our shared Agent Skills library and want to propose a single naming rule. What arguments can I bring?**

Anthropic's authoring guidance lists inconsistent patterns within a Skill collection among the things to avoid, and it gives four benefits of consistent names. They make it easier to:

1. Reference Skills in documentation and in conversation.
2. Understand what a Skill does from its name.
3. Organize and search through many Skills.
4. Maintain a professional, cohesive library.

A mixed set would be `testing-code` (gerund), `pdf-processing` (noun phrase) and `analyze-spreadsheets` (action-oriented) side by side. Each style is fine when used throughout. A uniform version in the suggested gerund form, verb plus -ing, would read `testing-code`, `processing-pdfs` and `analyzing-spreadsheets`.